**Adding my own header, query string value or body key to one call**

*Is there an escape hatch in the `anthropic` Ruby gem for tacking extra stuff onto a single Messages request? Mostly a header, maybe more later.*

There is. The Anthropic Ruby SDK accepts `extra_headers`, `extra_query` and `extra_body` inside `request_options:`, which explicitly send an undocumented header, query parameter or body parameter:

```ruby
anthropic = Anthropic::Client.new
value = "example"
anthropic.messages.create(
  max_tokens: 1024,
  messages: [{role: "user", content: "Hello, Claude"}],
  model: :"claude-opus-5-6",
  request_options: {
    extra_headers: {"my-header": value},
    extra_query: {my_query_parameter: value},
    extra_body: {my_body_parameter: value}
  }
)
```

One warning applies to all three: an `extra_` value replaces a documented parameter that has the same name. For security reasons, fill them only with trusted input data.